Closing the quarter, a finance analyst named Rosalind needs what Sarah wrote about the budget since the start of 2025. Older material and other people's comments would only clutter the results, and she does not want to learn each tool's own way of narrowing a search.

The search command in Anthropic's Enterprise Search plugin supports five filters: `from:`, `in:`, `after:`, `before:` and `type:`. The plugin applies them across each source's native query syntax, so Rosalind writes a filter once, whether the matches sit in chat, email or cloud storage. The plugin's README shows an example close to her need:

```
/enterprise-search:search from:sarah about:budget after:2025-01-01
```

In that line, `from:sarah` names the person and `after:2025-01-01` sets the date boundary. The example also contains `about:budget`, although `about:` is not among the five filters that the README lists.